Two weeks into rebuilding a booking system's calendar logic, Aiko wants two kinds of checking: a light look whenever she finishes a small piece, and one serious examination before the whole thing lands. She has been wondering whether one tool should do both.

Claude Code has a command for each stage. Both examine code. `/code-review` runs locally in her session and is best for quick feedback while she iterates, so it belongs in the daily loop of editing and rechecking. `/code-review ultra` starts ultrareview, a research preview feature that sends a fleet of reviewer agents into a cloud sandbox, and it is best for pre-merge confidence on substantial changes.

```text
/code-review
/code-review ultra
```

Aiko runs the first as she works and the second once the rebuild is ready to merge. Ultrareview requires signing in with a claude.ai account.